`@anthropic-ai/vertex-sdk`, Anthropic's TypeScript/JavaScript library for the Claude API on Google Vertex AI, does not support React Native at this time. Jest's `"jsdom"` environment is also unsupported for now, although Jest 28 or greater is supported with the `"node"` environment. Anyone interested in other runtime environments can open an issue on GitHub or upvote an existing one.